# Migration memo: moving an existing agent off the cloud sandbox

**To:** platform team
**Subject:** switching our Claude Managed Agents (beta) sessions on the Claude API to a self-hosted sandbox

Our test-running agent has used an Anthropic-managed cloud sandbox so far. The repositories and build caches that it works on sit on our own servers, so we want tool execution, files and network egress there too. A self-hosted sandbox does that while Anthropic goes on running the agent and receiving tool inputs and outputs. We are not adopting self-hosted Claude Managed Agents, the separate option for hosting the entire service.

**What we create.** One new environment of type `self_hosted`. With the Python SDK:

```python
import anthropic

client = anthropic.Anthropic()

environment = client.beta.environments.create(
    name="self-hosted", config={"type": "self_hosted"}
)
print(environment.id)
```

The Claude Console route is equivalent: open `platform.claude.com/environments`, click **Create environment**, and choose **Self-hosted** under **Hosting**.

**What cannot be scripted.** The environment key, which authenticates our worker process to the environment's queue, is generated only in the Console. Someone has to open the environment and click **Generate environment key**, even though the code above created it.

**What stays untouched.** The model setting. Our agent is configured with `claude-opus-5-6`, and the model belongs to the agent rather than the environment. Self-hosted sandboxes support every Claude model that Managed Agents offers, so a later switch to `claude-haiku-5-5` or `claude-fable-5-2` would be a change to the agent.

**What the move does not alter.** Data retention. Hosting the sandbox does not bring zero data retention (ZDR) eligibility; the only exception is self-hosted Managed Agents under Legacy ZDR. Sessions are stateful, and their transcripts persist until we delete them.